**Q: If `/pre-meeting` can't get my client's holdings, I assume Claude can save a clearly labelled sample portfolio so I still see some analytics?**

It can't. The `/pre-meeting` skill in Anthropic's Claude for Financial Advisors plugin tells Claude never to save a portfolio built on positions the advisor didn't supply. A save to the portfolio analytics platform may carry only the holdings from the portfolio platform, the custodian's holdings where the custodian supplies the shared figures, or an upload or paste from you, plus any proxy or exclusion you named for a position that wouldn't resolve. Stand-in, sample and illustrative positions are barred under any name, however clearly labelled. With none of the household's own holdings in hand, the skill has Claude omit the analytics, as for an unconnected platform, and say so.